Renaming a Poptin popup, pausing or resuming it, changing its domain, or deleting it are all tasks for a single skill, which also inspects existing popups and embedded forms. Questions about the current limits on creating and designing popups go to that same skill. It is called `manage-poptin-popups`, and it is part of Poptin's Claude marketplace plugin Pop Ups & Forms - Poptin.